Diego maintains a shared Python repository where several teammates run the same retrieval experiments. Each person has their own key for the embedding service, and he is tired of everyone editing the constructor before each run.

The `VectorDB` class from the Claude Cookbook's Contextual Retrieval guide (September 2024) handles this with an optional argument. It generates embeddings through Voyage AI, and it sets up that client as follows:

```python
class VectorDB:
    def __init__(self, name: str, api_key=None):
        if api_key is None:
            api_key = os.getenv("VOYAGE_API_KEY")
        self.client = voyageai.Client(api_key=api_key)
```

When a caller passes no key, the class falls back to the `VOYAGE_API_KEY` environment variable and hands that value to `voyageai.Client(api_key=api_key)`. Each teammate sets the variable once and writes `VectorDB("base_db")`. Anyone who needs a different key for one run can still pass `api_key` explicitly, and that value is used instead of the environment variable.